# Briefing: The Workato plugin for Claude

**What it is.** Workato appears among the plugins in the Claude marketplace, at claude.com/marketplace/plugins/workato. The listing carries the tagline "Automate workflows and connect your business apps" and includes an "Add to Claude" button for adding the plugin to Claude.

**What the listing says it does.** All of the plugin's described capabilities run through Workato's enterprise automation platform. The marketplace listing names four of them:

1. Executing enterprise automation recipes.
2. Managing integrations between business applications.
3. Monitoring the performance of workflows.
4. Creating complex data transformations.

The tagline pairs two themes, and the list reflects both. Running recipes and watching workflow performance correspond to "Automate workflows," while managing integrations corresponds to "connect your business apps." Data transformation is the fourth capability named alongside them.

**How users direct it.** Beyond running and overseeing automations, the listing states that users can build and deploy sophisticated business process automations. It says this is done with natural language commands, meaning instructions written in ordinary language, and it gives streamlined operations as the purpose.

**Whose claims these are.** The capabilities above, including the words "sophisticated" and "complex," are the listing's own description of the Workato plugin.